# Questions operators ask about observability in self-hosted Claude Managed Agents

With self-hosted Claude Managed Agents, you run the server, its database, and the sandboxes where agents use shell and file tools. These questions tend to come up once a server is running.

**Which directory holds the server's log files?**
None does, because the server keeps no log files. Its log goes to standard error. Docker, Kubernetes, or a service manager picks it up from there when the server runs under one of them.

**Can log lines also go to an OpenTelemetry collector?**
Yes. Set this environment variable:

```
OTEL_LOGS_EXPORTER=otlp
```

The server then sends its log lines to your collector as well. Those lines can identify people.

**Why is the tracing backend empty?**
Traces and metrics aren't recorded at all until the standard OpenTelemetry environment variables turn them on. Once they're on, the only place the server sends them is where those variables point. Metrics can also be exposed through a Prometheus endpoint.

**What limits how long telemetry lasts?**
Your own systems do. The server stores no traces or metrics, so retention for them and for the log is whatever your log pipeline, collector, and tracing backend apply.

**How can an administrator connect a model reply to a session?**
The server keeps a record of each model reply for this purpose. The record lets an administrator find both the session and the people behind the reply. It lasts 45 days by default and survives deletion of the session.

**Does that record include the prompt or the reply text?**
It includes no conversation content. It holds IDs and, where single sign-on is in use, people's identifiers. Those identifiers can be email addresses.